Legal teams working on contracts were the audience Anthropic singled out when it set out to make Claude's document edits easier to follow. Its answer, announced on December 16, 2026, had two parts: a single list of Claude's tracked changes, each available to accept or reject, and an expanded sidebar that places those edits beside the chat for follow-up questions. Together these make up the redesigned redlining in Claude for Word.